The makers of a spreadsheet copilot plan to offer it on more than one model and more than one cloud. Their request builder says nothing about what should happen when earlier reasoning no longer matches an edited history, on the assumption that the default is the same everywhere.

It is not. The field is `prefix_mismatch_behavior`, part of preserved thinking, and it governs the prefix check, which tests whether the conversation before a replayed `thinking` block is unchanged. Its default differs by model and by surface. Left unset, a mismatch may only be recorded as `thinking_mismatch_allowed`, and a later request can get a 400 instead.

For production, the team sets the field explicitly, to `"error"` or to `"drop_block"` (which needs `adaptive` thinking), and monitors the 400s or the entries. Without the beta `thinking-binding-controls-2026-08-01`, responses have no `input_transformations` and drops are silent.